**Approving a custom Claude Code channel for an organization**

A channel plugin that a team built and published to its own marketplace isn't on Anthropic's default allowlist, the channel plugins in `claude-plugins-official`. An admin who wants it approved can include it in the organization's `allowedChannelPlugins` list. Keep in mind that this list is a substitute for the default Anthropic allowlist rather than an extension of it. Channels, the MCP servers that deliver external events to a Claude Code session, are a research preview feature that Team and Enterprise organizations have to enable explicitly.